Can Anthropic's review role alter or remove what a customer wrote in reply to a review? In the Claude Platform Enterprise Frontier Safeguards (EFS) setup for a customer-held S3 bucket, it cannot. The role's write and delete grants cover only review cases, summaries and notices, so responses can be read and listed and nothing more. Both of those abilities are also withheld from sessions labeled with the source identity `anthropic-efs-review-removal`. The responses are the objects under `review-responses/`, and the two statements that reach them are `ReviewReadsCasesAndResponses` and `ReviewListsCasesAndResponses`.